For a bedtime-story kiosk in a children's bookshop, the developer wants Claude's words to appear on screen bit by bit. A first attempt tried to read text from every event in the response stream, but only some events carry text.

In the Anthropic PHP SDK, the new text sits in events of class `RawContentBlockDeltaEvent` whose `delta` (the incremental piece of content) is a `TextDelta`. Both classes live in `Anthropic\Messages`. Testing for both with `instanceof` skips everything else, and `$event->delta->text` holds the fragment to print.

```php
use Anthropic\Messages\RawContentBlockDeltaEvent;
use Anthropic\Messages\TextDelta;

$stream = $client->messages->createStream(
    model: 'claude-opus-5-6',
    maxTokens: 64000,
    messages: [['role' => 'user', 'content' => 'Tell a story about a sleepy owl']],
);

foreach ($stream as $event) {
    if ($event instanceof RawContentBlockDeltaEvent && $event->delta instanceof TextDelta) {
        echo $event->delta->text;
    }
}
```

Named parameters need SDK v0.5.0+. Streams from `->beta->messages` use `Beta`-prefixed classes instead.